Proxy, firewall, and model gateway checks are extra work in some upgrades of self-hosted Claude Managed Agents. They apply under two conditions together: the release you are leaving is 0.16.0 or earlier, and traffic to or from your server passes through one of those three components. The checks fall into two groups. One group covers requests arriving at your server, and the other covers model calls that the server makes to your inference provider.